According to the portfolio skill in Anthropic's claude-for-legal ip-legal plugin, a US trademark needs a §8 Declaration of Use between the 5th and 6th anniversary of registration, or a §71 filing for Madrid designations. A combined §8/§9 renewal follows at 10 years and every 10 years thereafter. Filings under §8 and §9 have a 6-month grace period with surcharge, but the underlying use itself gets no grace. §15 Incontestability becomes available after 5 years of continuous use. The skill treats computed dates as reference only, to be confirmed with the registry.